Each time the tunnel URL changes during local work on a Zoom App, the Marketplace config has to be updated with the new address. The recommended setup for local development is an HTTPS tunnel that is stable, such as ngrok or something equivalent. Both points make up the fifth step of the Zoom Apps SDK preflight runbook in the partner-built Zoom plugin for Claude, a step headed "Confirm Local Development Tunnel".